**Q: I'm new to the Zoom Meeting SDK on Windows and want to share content my program generates, as if it were a screen share. What do I implement?**

Implement `IZoomSDKShareSource`, declared in `<rawdata/rawdata_share_source_helper_interface.h>`. The example in the Zoom plugin's "Send Raw Data" guide overrides two callbacks. `onShareSendStarted` receives an `IZoomSDKShareSender*`, stores it, and starts a detached thread that sends frames. `onShareSendStopped` sets the stored sender to `nullptr`.

```cpp
void onShareSendStarted(IZoomSDKShareSender* pSender) override {
    share_sender_ = pSender;
    std::thread([this]() { SendShareFrames(); }).detach();
}

void onShareSendStopped() override {
    share_sender_ = nullptr;
}
```

The class's own `SendShareFrames()` method loops on `while (share_sender_)`, so clearing the pointer is what ends the send loop.